**Decision guide: which PDF source can I use on my Claude platform?**

A PDF reaches Claude in a `document` content block, and the block's `source` says where the file comes from. A base64 source carries the encoded PDF inside the request. A `file_id` source points to a file uploaded earlier through the Files API. Every Claude model supports PDFs, so the choice between sources depends on the platform you deploy to.

**Are you on the Claude API, Claude Platform on AWS, or Claude Models on Google Cloud (Anthropic managed)?** PDFs work with all models through the Messages API and through Managed Agents, and no restriction on source type is listed for these three.

**Are you on Amazon Bedrock?** Both the Messages API and Managed Agents accept PDFs for all models, but the file has to be sent as base64.

**Are you on Amazon Bedrock (bedrock-runtime) or Claude Models on Google Cloud (Google managed)?** Use the Messages API and encode the PDF as base64. That is the only source type supported, and it covers all models.

**Are you on Microsoft Foundry?** All models read PDFs through the Messages API. Before referencing a file by `file_id`, confirm that your deployment is Hosted on Anthropic, because that source type requires it.

| Platform | API with PDF support | Source condition |
| --- | --- | --- |
| Claude API, Claude Platform on AWS, Claude Models on Google Cloud (Anthropic managed) | Messages API, Managed Agents | None listed |
| Amazon Bedrock | Messages API, Managed Agents | Base64 only |
| Amazon Bedrock (bedrock-runtime), Claude Models on Google Cloud (Google managed) | Messages API | Base64 only |
| Microsoft Foundry | Messages API | `file_id` needs Hosted on Anthropic |